**We maintain services on Claude Opus 4.6, Sonnet 4.6, Opus 4.7, and Opus 4.8. Do they think by default, and can one thinking config cover them all?**

None of the four thinks unless the Messages API request sets `thinking`. The modes they accept differ:

| Model | Supported thinking |
| --- | --- |
| Claude Opus 4.8 (`claude-opus-4-8`) | Adaptive only |
| Claude Opus 4.7 (`claude-opus-4-7`) | Adaptive only |
| Claude Opus 4.6 (`claude-opus-4-6`) | Adaptive or manual |
| Claude Sonnet 4.6 (`claude-sonnet-4-6`) | Adaptive or manual |

Adaptive thinking lets Claude determine when and how much to think. Manual extended thinking is the legacy option, with `type: enabled` and a `budget_tokens` value.

The setting that works across your whole fleet is `thinking: {"type": "adaptive"}`. A manual config would be accepted on the two 4.6 models and return a 400 error on Opus 4.7 and Opus 4.8.